**Q: Which tools does the Zoho Invoice plugin for Claude expose?**

Four. The Zoho Invoice MCP connector, the plugin in the Claude marketplace on claude.com that lets AI assistants manage invoicing and payment data using natural language, lists these tool names:

- `ZohoMCP_executeTool`
- `ZohoMCP_getFeatures`
- `ZohoMCP_getSchema`
- `ZohoMCP_listTools`

All four share the `ZohoMCP_` prefix. None is named after a particular record type, even though the listing says that the connector can create, retrieve, update and manage invoices, customers, estimates, expenses and payments. The marketplace listing gives the tool names only, without describing their parameters.